**Can a person sign off before the agent acts?**

*My manager wants some say over what our browser agent does before it happens. Must I build that gate into the driver, the code that controls the browser?*

The SDK can run the gate ahead of your driver. Anthropic's Python and TypeScript SDKs run checks that you configure for the browser and computer toolsets, which are in beta. One such check is an approval callback, which fits your manager's request. Another is a URL policy for `navigate`. The SDK sends your driver only the calls that pass the configured checks, so a call that fails one doesn't reach the driver. The SDK runs the checks that you set up, so configuring them is your job.